**`ccr:*` claims and the `act` claim**

The `ccr:*` claims and the `act` claim, an RFC 8693 delegation chain object, are where a service should read identity in a Claude Code session token. This holds for self-hosted environments, which are in public beta on Team and Enterprise plans. Three flat claims, `account_email`, `organization_uuid` and `account_uuid`, are backward-compatibility duplicates that may be removed. `account_email` repeats `act.email` and is absent whenever `act.email` is. Tokens can include further claims, and a service should ignore any it doesn't recognize.